A customer-managed encryption key (CMEK) takes effect at different times depending on the workspace's history, on both Claude Platform and Claude Platform on AWS. Attach it before the workspace has handled any request, and it takes effect with the first request. Attach it to a workspace already in use, and up to a day can pass; data written during that wait remains under Anthropic's key. For this reason Anthropic recommends starting with a new workspace.